`StopFailure` hooks in Claude Code match on error type. Values include `rate_limit`, `authentication_failed`, `oauth_org_not_allowed`, `account_on_hold`, `billing_error`, `invalid_request`, `model_not_found`, `server_error`, `max_output_tokens`, `cloud_credential_error`, and `unknown`; separate several with `|` only. The type `cloud_credential_error` covers cloud credentials failing to load, and it requires Claude Code v2.1.267 or later, or v2.1.317 or later for Azure credentials.

```json
{
  "hooks": {
    "StopFailure": [
      {
        "matcher": "rate_limit|billing_error",
        "hooks": [
          { "type": "command", "command": "/path/to/alert.sh" }
        ]
      }
    ]
  }
}
```